A 400 error can come from a proxy or gateway that filters headers while leaving the request body alone. In Claude API requests that use the beta controls for preserved thinking, the setting reaches the API without the header it needs, and the request is rejected. The failing combination is a forwarded `thinking.block_binding` setting with the `thinking-binding-controls-2026-08-01` beta, which belongs in `anthropic-beta`, removed along the way.